**Resolving `431` on a Claude apps gateway**

A `431` from the Claude apps gateway signals request headers that are too large, which can affect developers in many identity provider (IdP) groups. Start with the first of these steps that applies:

- If the gateway is older than v2.1.284, upgrade it.
- If `limits.max_request_header_bytes` is set, raise the value or remove the key.
- If neither applies, or `431` continues afterward, have the IdP emit fewer groups.